Organizations that share a Slack channel with another organization can, as of a beta dated October 14, 2026, have Claude answer inside that channel. Slack's name for such shared spaces is Slack Connect channels, and the product that now supports them is Claude Tag. Anthropic published the news in its Claude changelog under the Beta label, noting that an admin has to allow it because it starts switched off.